`for event in stream`, the plain Python loop over a self-hosted Claude Managed Agents session's events, contains no reconnection logic. That is a limit on long turns, because the server can close a stream that has carried no events for 10 minutes, even while the agent is still at work.

```python
with client.beta.sessions.events.stream(session_id) as stream:
    for event in stream:
        print(event.type)
```

Code that must keep following such a session has to reconnect on its own.